`API_PROVIDER` is the environment variable that tells the Anthropic Computer Use Demo, a Docker-based reference in anthropics/claude-quickstarts, which cloud provider to use for Claude. The value `bedrock` selects Bedrock and the value `vertex` selects Vertex. It is passed as a `docker run` flag:

```bash
-e API_PROVIDER=bedrock
-e API_PROVIDER=vertex
```

Setting the variable is not enough by itself. Bedrock also needs AWS credentials, and Vertex needs Google Cloud credentials, each with appropriate permissions to use Claude on that platform.